The `agent` setting arrived in Claude Code 2.0.59 on December 4, 2025. It configured the main thread of a session with three things taken from a specific agent: that agent's system prompt, its tool restrictions, and its model. Version 2.0.59 paired the setting with a command-line flag, `--agent`, which overrode the `agent` setting for the current session.